`voyage-4-large` is the latest-generation successor to `voyage-3-large` from Voyage AI by MongoDB, a third-party embeddings provider usable with Claude Platform applications. It offers the best general-purpose and multilingual retrieval quality in Voyage AI's text embedding lineup. The two generations match in size: each has a 32,000-token context length and returns 1024-dimension vectors by default, with 256, 512, and 2048 dimensions as alternatives. In Python, with the `voyageai` package:

```python
import voyageai

vo = voyageai.Client()
result = vo.embed(["Sample text 1"], model="voyage-4-large", input_type="document")
```